A Classic scope in Zoom OAuth is written in the format below, according to the scopes architecture guide in the partner-built Zoom plugin for Claude:

```
{resource}:{action}:{level}
```

The guide gives three examples. `meeting:read` lets an app read the user's own meetings. `meeting:write:admin` lets it create or update meetings for all users on the account. `recording:read:master` lets it read recordings across all sub-accounts.